**Will the cheaper setup give worse answers?**

The lead of a grant-writing tool on Claude Sonnet 5.5 wants two assurances before changing how the prompt cache is handled: that quality holds, and that Anthropic's figures describe the call she plans to send.

Anthropic measured cache durations on a small agent that triages bug reports, inserting pauses before some turns to simulate a person's delay. Accuracy stayed within run-to-run noise at every setting measured.

Her planned call is a keep-alive request, a replay of the previous request that renews the 5-minute cache. The keep-alive cost figures for Claude Opus 5.5 and Sonnet 5.5 came from requests sent with `max_tokens: 1`. A `max_tokens: 0` request also refreshed an existing cache entry on Claude Fable 5.1, Opus 5.5, Sonnet 5.5 and Claude Haiku 5.5. The results are directional, so she should also measure her own workload.